Marcus manages roles for a publishing house. He granted web search to the fact-checking team, confirmed that everyone was in the right group with their role set to "Custom," and still no fact-checker can search.

He should look one level up. In a Claude Enterprise organization, an Owner or Primary Owner can toggle a feature on or off for the entire organization. That toggle is the main switch, and custom roles are the per-member switches underneath it. If a feature is disabled at the organization level, no custom role can grant it.

So Marcus asks an Owner or Primary Owner to enable web search for the organization. Only once it is enabled there can custom roles control who gets access, for example granting it to the fact-checkers while leaving it out of other teams' roles.